**Q: Claude's gift pyramid says we don't have enough prospects, so I guess the campaign is dead. Odd, since last time we closed about one in two of our top asks.**

Don't call it off on that basis. The gift pyramid that Claude draws in the Claude app is a stress test, not a verdict on whether to launch. Its prospect ratios, 3-to-1 or 4-to-1 prospects per gift, are sector rules of thumb, and an organization's real close rate can be better or worse. Your history is exactly what to add. Tell Claude that your top-tier conversion is closer to 2-to-1, and the prospect counts will tighten accordingly. Then look at the gaps again with your own rate in place.